An HR help desk lead at a home-care agency watches her queue fill with requests from workers in the field, and she wants evidence that an AI assistant can shrink it. Anthropic's customer case study on Fountain, a frontline workforce management platform powered by Claude, includes a relevant number. One Fountain customer reported a 30% drop in HR support tickets after enabling the AI assistant. The figure is that customer's own report. Support work was part of Fountain's goal from the outset: Chief Product Officer Salim Jernite listed "resolving support issues" among the tedious tasks Fountain wanted to automate because they were too nuanced for rules-based systems. She can cite the 30% decrease with that attribution attached.